**I've wired up plenty of MCP servers. Which tool names does the Smartling one list?**

The Smartling plugin's page in the Claude marketplace lists seven tools:

```
smartling_execute_read_only_tool
smartling_execute_write_tool
smartling_get_tools_definition
smartling_list_skills
smartling_list_tools
smartling_load_skill
smartling_search_tools
```

Every name starts with the `smartling_` prefix. Two contain `execute`, namely `smartling_execute_read_only_tool` and `smartling_execute_write_tool`. Three contain `tools`: `smartling_get_tools_definition`, `smartling_list_tools` and `smartling_search_tools`. The remaining two mention skills, `smartling_list_skills` and `smartling_load_skill`. These seven are the listed tools of the MCP server that brings Smartling's translation and localization features into an AI assistant.